**How to follow a Claude Managed Agents session while it runs**

These steps draw on the advice that Anthropic's launch-your-agent skill for Claude Code gives for watching a session in Claude Managed Agents. They assume this setup, with `ANTHROPIC_API_KEY` stored in `.env` and the session's ID in `SESSION_ID`:

```bash
set -a; source .env; set +a
BASE=https://api.anthropic.com/v1
H=(-H "x-api-key: $ANTHROPIC_API_KEY" -H "anthropic-version: 2023-06-01" \
   -H "anthropic-beta: managed-agents-2026-04-01" -H "content-type: application/json")
```

1. If the stream seems frozen, check the curl command for `-N`. A forgotten `-N` flag is one of two explanations the skill offers. The other is that the run is simply long, and the skill counts 8–10 minutes as normal.

2. Poll the session's `.status` instead of staring at the stream. Read it with Python, because the payload carries the agent's `system` prompt with literal newlines, which makes jq fail with "control characters … not allowed".

```bash
curl -sS "$BASE/sessions/$SESSION_ID" "${H[@]}" -o /tmp/resp.json -w '%{http_code}\n'
python3 -c "import json,sys; d=json.JSONDecoder(strict=False).decode(open('/tmp/resp.json').read()); print(d['status'])"
```

3. Treat `requires_action` as your turn. The agent has stopped to wait for either a tool confirmation or a custom tool result from you, so read the last events and send the answer.

4. Open the session in the Console at platform.claude.com once it is ready to review. The skill gives the address as `…/workspaces/<workspace>/sessions/<SESSION_ID>`, following the pattern of its other Console links, and says to confirm it on first click. Should it return a 404, use the sessions list instead.